**Annotated schema: storing links from Claude Platform OAuth**

A scheduling product built on Claude Platform OAuth (a Beta Service whose endpoints, parameters and behavior can change) keeps one row per link in its own database:

```sql
CREATE TABLE claude_links (
  connection_id   TEXT PRIMARY KEY,
  kind            TEXT NOT NULL CHECK (kind IN ('customer', 'sign_in')),
  user_profile_id TEXT,
  access_token    TEXT,
  refresh_token   TEXT
);
```

`connection_id` serves as the key for both kinds of row. A connection is the record of a link to the app, and its ID starts with `ocon_` whichever kind it is, so that prefix alone does not tell the rows apart.

`kind` does that job. A customer's connection ties the customer's Claude organization to one of the product's user profiles. A sign-in connection ties one person's Claude account to the app.

`user_profile_id` is filled in for customer rows. A user profile is a record that stands for one customer, and it is kept in the product company's own Claude organization (its organization account with Anthropic), next to the OAuth app and the operator service account. The customer that links for billing has a separate Claude organization, so two organizations take part in every billing link.

`access_token` has different powers depending on `kind`. On a customer row it can bill that customer and no other. On a sign-in row it can bill nobody, so billing code should filter on `kind = 'customer'` and on the matching profile.

`refresh_token` is nullable. `auth.claude.com` returns an access token for a connection, and it adds a refresh token with `offline_access`. A row created without `offline_access` has nothing to put in this column.